# The routing workflow: classify first, then answer

Routing is a multi-LLM pattern that selects a specialized path based on characteristics of the input. The Claude Cookbook notebook "Basic workflows" (published December 19, 2024) implements it in Python as a function named `route()`, alongside prompt chaining and parallelization. All three are sample implementations meant to demonstrate core concepts, not production code.

A route is a named specialist prompt. The customer support example defines four of them in a dictionary: `billing`, `technical`, `account` and `product`. Handling one input takes two LLM calls. The first, the selector call, explains its reasoning and names a team inside XML tags. The second answers the input with that team's prompt. In the excerpt below, `llm_call` and `extract_xml` come from the notebook's `util` module, and `selector_prompt` holds the classification instructions together with the input.

```python
route_response = llm_call(selector_prompt)
reasoning = extract_xml(route_response, "reasoning")
route_key = extract_xml(route_response, "selection").strip().lower()

print("Routing Analysis:")
print(reasoning)
print(f"\nSelected route: {route_key}")

selected_prompt = routes[route_key]
return llm_call(f"{selected_prompt}\nInput: {input}")
```

The function reports its decision as it works. For every ticket it prints the available routes (`['billing', 'technical', 'account', 'product']`), then a "Routing Analysis" containing the selector's reasoning, then the selected route. The specialist's reply is the return value.

In the notebook's recorded run, three test tickets went to three different specialists:

| Ticket | Selected route |
|---|---|
| John cannot log in ("invalid password" error) | `account` |
| Sarah sees a $49.99 charge instead of $29.99 | `billing` |
| Mike wants a bulk export of project data to Excel | `technical` |

None of the three was sent to `product`.